**The `PermissionRequest` hook in Claude Code**

`PermissionRequest` is a Claude Code hook that was added in version 2.0.45, released on November 18, 2025. It lets custom logic decide tool permission requests, approving or denying them automatically. Version 2.0.45 also brought support for Microsoft Foundry to Claude Code. A later release, 2.0.54 on November 26, 2025, enabled `PermissionRequest` hooks to process "always allow" suggestions and to apply permission updates.